**How much permission does reviewing Claude's Slack configuration take?**

Reading the settings that apply in Slack channels and listing where Bundles (named sets of access) are attached requires just one scope. An admin preparing a key for this audit can stop at `read:claude_tag`. The key itself must be an Enterprise Admin API key, placed in `ANTHROPIC_API_KEY` for the SDK to pick up. These requirements belong to the beta Claude Tag API, offered only to Claude Enterprise organizations.